`bucket_width` is an optional parameter of `GET /v1/organizations/analytics/user_cost_report`, the legacy per-user cost report for Claude Enterprise plans. It accepts `1d`, `1h` or `1m` and splits each user into one row per time bucket that has usage, filling in each row's `starting_at` and `ending_at`. Buckets count toward `limit`, so a single page can hold several rows for the same user. Setting it makes `ending_at` required, and with `1m` the range may span at most 24 hours.

```http
GET /v1/organizations/analytics/user_cost_report?starting_at=2026-03-01T00:00:00Z&ending_at=2026-03-08T00:00:00Z&bucket_width=1d
```